**A high eval score with my skill injected into the system prompt proves the Claude agent will use that skill in the real app, right?**

It doesn't. Appending a skill file to the system prompt measures only whether the content is good, since the model never has to locate it. To also test whether the model finds and uses the skill, the eval must load it through your app's real skill-discovery path.

Neither wiring is wrong; they measure different things. The `/claude-api hillclimb` workflow has you pick one whenever the target is a skill or instruction file, and the eval runner has to implement the one you picked. For your question, choose the discovery path and change the runner so that it stops injecting the file.